At a 40-person architecture firm on the Claude Team plan, office manager Delphine wants everyone to be able to ask Claude about tasks in the firm's issue tracker. She holds the Owner role and assumes that either each employee sets this up alone or her own login will cover the whole staff.

Neither assumption matches how connectors work on Claude Team and Enterprise plans. A connector links Claude to an outside service, and on these plans setup has two stages. First, an Owner adds the connector for the organization. Then each member connects to it with their own account at the service. Delphine adds the issue tracker's connector once, and afterward she tells the architects that each of them still has to connect and sign in to the tracker personally.